A Mac administrator at a university sees a block event in her security console and needs to confirm whether the file belongs to Claude. She looks in `~/Library/Application Support/Claude/` and finds nothing that matches.

Her campus runs Claude Desktop on third-party (3P), which uses a different folder. The agent helper, the signed binary through which the app runs chats, tasks, and Code sessions, is here on macOS:

```
~/Library/Application Support/Claude-3p/claude-code/<version>/<build-id>/claude.app/Contents/MacOS/claude
```

The folder she checked first is the one for standard (non-3P) installs, which use `~/Library/Application Support/Claude/` with the same subpath beneath it.

The `<build-id>` part is a 12-character name that differs between builds of the helper. The path is useful for identifying the file, but her allow rule should match the signing identity so that it keeps working after version updates.